Sending audio from a headless machine with the Zoom Video SDK for Linux means managing an `IZoomVideoSDKAudioSender*` over its lifetime. In the Zoom plugin's headless example, the pointer is saved in `onMicInitialize` and cleared to `nullptr` in `onMicUninitialized`. Between those points, `onMicStartSend` is where PCM audio goes out and `onMicStopSend` covers the stop. These four overrides make up the example's implementation of `IZoomVideoSDKVirtualAudioMic`.

```cpp
void onMicInitialize(IZoomVideoSDKAudioSender* sender) override { sender_ = sender; }
void onMicStartSend() override { /* Send PCM audio */ }
void onMicStopSend() override {}
void onMicUninitialized() override { sender_ = nullptr; }
```